**Q: We rely on `/code-review` in Claude Code, but I'd like evidence that it catches the kinds of bugs we actually ship. Can I measure that?**

The `/eval-builder [question]` skill is built for this. It tests `/code-review` against your repository's past bugs and tunes `REVIEW.md` from the results. The same skill has a second use: testing a Claude Approvals custom classifier. Before running it, confirm three prerequisites. You must be signed in with a Claude subscription, be on Claude Code v2.1.346 or later, and have feature-flag fetching available. The question argument is optional, so `/eval-builder` alone is a valid way to start.